**Can the Claude API tell me which part of my prompt broke the cache?**

*I've been dumping request bodies and diffing them by hand to work out why prompt caching misses. It's tedious, and our prompts are assembled from many pieces. Is there anything built in?*

Yes, use cache diagnostics. With that feature, the API compares consecutive requests and reports where the prompt prefix diverged. The prefix is the opening part of the prompt that caching tries to reuse, and it must be identical for a hit, so the point of divergence shows you which part to fix.

Cache diagnostics automatically handles many steps of the usual manual troubleshooting list. That list includes confirming that cached sections match across calls and that the breakpoint, the block marked with `cache_control`, is not on changing content.